Sending a follow-up email to a sales lead stays in the business owner's hands when Claude ranks leads with Anthropic's Small Business plugin. Claude's instructions are to write the message as a draft and stop there, leaving the owner to send it from their own inbox. This draft-only rule is the first approval gate of the `lead-triage` skill, which lives in the anthropics/knowledge-work-plugins repository on GitHub.